Owners who cannot stage posts through HubSpot still need a way to schedule them. The answer is a six-column CSV file that they import into Buffer, Later or whichever scheduler they prefer, with this header line:

```
Date,Time,Channel,Caption,ImageURL,Status
```

Anthropic's Small Business plugin defines this file as the CSV fallback of its social-content-engine skill, for use whenever HubSpot staging is unavailable.